Is it done yet? A developer adding Claude to a theatre's lighting-cue editor keeps checking on a job that the development environment pushed to the background. The job is a `dotnet run` program that uses reflection to print every member of the Claude API C# SDK, and it was written only to learn one class name.

Such a probe is a poor route to type names. Its first compile is slow enough that many environments background it, which leaves the developer, or a coding agent, stuck polling for output. Class and property names can be read straight from the installed DLL, and this search is fast and sufficient:

```
strings ~/.nuget/packages/anthropic/*/lib/*/Anthropic.dll | grep -i memory
```

Any term can replace `memory`. The names found go into `Program.cs`, where a wrong member produces a `CS1061` compiler error in seconds. One limit applies: snake_case wire fields such as `stop_reason` will not appear in this output.